**Q: If I set PR Steward to On, does it only pick up brand-new pull requests? We have plenty already open, some drafts, and a few from bots.**

New ones aren't the only trigger. In a repository set to **On**, PR Steward starts when an eligible pull request is opened, reopened, or marked ready for review. It also starts at the next push to an open one that it hasn't started on before, so your existing eligible pull requests get picked up as people push.

For drafts, choose **On (including drafts)**, which behaves like **On** and also covers draft pull requests. Bots are handled more narrowly: on a pull request from a bot that the repository lists, PR Steward starts only after a check fails or when someone asks.